A platform engineer at a logistics company has switched her team to auto mode in Claude Code, which runs without routine permission prompts by sending tool calls through a classifier. Within a day, developers report that uploads to the team's build bucket keep getting blocked, even though the bucket belongs to the company.

The setting she needs is `autoMode.environment`, and for most organizations it is the only `autoMode` field that has to be set. It tells the classifier which repos, buckets, and domains are trusted. The classifier relies on this list to decide what "external" means, so any destination left off it is a potential exfiltration target. To reach every developer, she puts it in managed settings:

```json
{
  "autoMode": {
    "environment": [
      "$defaults",
      "Trusted cloud buckets: s3://acme-build-artifacts"
    ]
  }
}
```

The classifier does not read `autoMode` from a project's `.claude/settings.json` or `.claude/settings.local.json`.